**Reading a long list of Zoom users one page at a time**

When a list of Zoom users is longer than one response, a client asks for a batch with `first: 100` and marks its starting position by passing a cursor to `after`. The reply lists records as `edges`, each pairing a `node` with its `cursor`, while `pageInfo` reports `hasNextPage` and `endCursor`. The partner-built Zoom plugin (anthropics/knowledge-work-plugins) describes this in its GraphQL reference as the cursor-based pagination of the beta Zoom GraphQL API.

```graphql
query PaginatedUsers($cursor: String) {
  users(first: 100, after: $cursor) {
    edges {
      node {
        id
        email
      }
      cursor
    }
    pageInfo {
      hasNextPage
      endCursor
    }
  }
}
```